**Two content-looking fields in one response. Which one do I store as conversation history?**

Store `content`. In the Claude API's Resumable Messages beta (header `resumption-2026-10-08`), a paused response sorts its output by whether each block finished. Finished blocks are in `content`, and those are the ones that you return in an `assistant` message when you resume. Unfinished output is in `incomplete_content`, as items like this one:

```json
"incomplete_content": [{ "type": "incomplete_text", "text": "An ind", "citations": null }]
```

Treat those items as information only, and keep them out of `messages`. The resumption token in `stop_details.resumption` stands for the incomplete block, and the API replays that block itself when you send the token back.